**Organization-level reasons a bucket registration fails**

Two refusals of an Admin API bucket registration for Enterprise Frontier Safeguards (beta) concern the organization rather than the bucket. When the response directs you to your Anthropic account team, the organization is able to send the requests, but Anthropic has not approved it to use customer-owned storage. When the feature is not available to the organization at all, the response's `error.details.error_code` is `organization_not_eligible`.